While checking a story, a science journalist finds a report on Zenodo and wants to read it alongside Claude, leaving notes on the pages. She has two addresses to choose from: the page that describes the report, and the link to the file itself.

She should give Claude the link to the file. The PDF Viewer plugin (GitHub repository anthropics/knowledge-work-plugins) has a skill named `view-pdf` that can open any direct HTTPS PDF URL, with bioRxiv, Zenodo and OSF named as examples. Its instruction is to "use the direct PDF link, not the landing page".

Claude passes that direct link as `url` to `display_pdf`, the tool that opens a PDF in the interactive viewer. Among web sources, arXiv has its own handling, because its `/abs/` URLs convert to the PDF automatically.